# How to block Claude Desktop SSH sessions on hosts where the sandbox can't start

In an SSH remote session, Claude Desktop runs Claude Code on the remote host. If your organization's policy includes a sandbox and the host can't start it, the configuration key `sshHostSandboxUnavailable` decides the outcome. Left unset or set to `warn`, the Code session runs with a warning, and shell commands can run outside the sandbox. Set to `refuse`, the session is stopped. Roll out `refuse` in this order.

**1. Update devices.** Earlier versions of Claude Desktop treat these sessions as they would under `warn`. On Windows and Linux, a profile containing the key can also turn off the other settings on those earlier versions. The configuration changelog lists the versions.

**2. Update the gateway, if one is involved.** When a Claude apps gateway delivers your configuration, update it as well. An older gateway doesn't start with the key.

**3. Put the key where your configuration comes from.**

- With a bootstrap server or the Enterprise Admin Console, set the key there. Claude Desktop drops a value from a device management profile in that setup.
- In any other setup, add the key to a profile that holds your whole configuration, since a profile that sets it replaces the local configuration. A device's first profile also changes other behaviors.

**4. Write the value in lower case.** The accepted spellings are `refuse` and `warn`. Any other value that isn't empty, `Warn` for example, counts as `refuse`.

**5. Tell users about the restart.** Expect Claude Desktop to ask for a restart after the key changes, including from people who never use SSH.